You want your application on the latest Claude Opus model, and you also want to understand every line that gets touched along the way. In Claude Code, you can describe that goal in ordinary words and let Claude do the editing, with an account of what changed and why accompanying the work. The feature that does this is the `migrate` subcommand of the `claude-api` Agent Skill, typed as `/claude-api migrate this project to the latest Claude Opus model`.